**Q: I'm new to running a project like this, and honestly I don't know who in my department to talk to first about Claude, or what order to do things in. Does Anthropic's government webinar deal with the people side at all?**

Both concerns were on the agenda of Anthropic's webinar "Best Practices for Government: Expanding Claude Across Your Department", scheduled for January 20, 2027. One item covered whom to bring in for each area of a rollout, separating two roles: who can say yes and who does the work. Another item covered how to get started, offering a simple roadmap along with a template worksheet for attendees to fill in for their own department.